Emoji and picture cues are fine on a child's worksheet even though the Design type used to create the canvas has a "never emoji" rule; that rule concerns icons in polished design work. Color and illustration are welcomed too. The aim is a warm, generous, visual handout where the first step is obvious at once, young readers get large friendly type, the big idea or rule is prominent, and writing room stays open. If the teacher named a home language, key words carry a gloss in it. Anthropic's `k12-lesson-differentiation` skill gives Claude this design brief.